**Our new engineers should land in the Engineering group the moment they join Claude Enterprise. Can the invitation itself handle that, or do I have to watch for acceptance?**

The invitation can do it. `POST /v1/organizations/invites` in the Admin API takes an optional `rbac_group_ids` field, a list of group IDs that begin with `rbac_group_`. The member is assigned to those groups when they accept.

```python
client = anthropic.Anthropic()

invite = client.organization.invites.create(
    email="newhire@example.com",
    role="user",
    rbac_group_ids=["rbac_group_01UvWxYzAbCdEfGhIjKlMn"],
)
```

That Python SDK call needs a key with `write:rbac_groups` in addition to `write:members`. The extra scope applies whenever the list is non-empty, since placing someone in a group can give them the permissions attached to that group's roles.